**The `--web` session viewer won't open**

*I ran `ant beta:sessions connect` with `--web` for a Claude Managed Agents session, and the viewer never came up. What should I try?*

Work through these in order, on the machine where the ant CLI (1.32.0 or later) is running:

1. Copy the URL from your terminal into a browser's address bar. Do this within 2 minutes of the CLI printing it.
2. If nothing opens, or the 2 minutes are up, press Ctrl+C, rerun the command with `--no-browser` added, and paste the new URL.
3. If that URL also fails, press Ctrl+C, run the command without `--web`, and follow the session in the terminal view.

A machine with no browser should go straight to step 3.